A new IT manager at a construction group needs an inventory of the company login systems connected to Claude. The group has one parent organization and several subsidiaries, and she has been emailing each subsidiary's administrator to ask.

The Compliance API gives her the list directly. GET `/v1/compliance/organizations/{organization_id}/settings` returns `identity_providers`, the identity provider (IdP) connections of the parent organization, oldest first. Each entry looks like this:

```json
{
  "id": "id",
  "directory_sync_enabled": true,
  "shown_at_sign_in": true,
  "sso_enabled": true,
  "sso_restricted_to_scim_directory_members": false
}
```

`id` is the connection's unique identifier, while `directory_sync_enabled` and `sso_enabled` say whether directory sync and single sign-on through it are enabled. The other two fields cover listing on the sign-in page and limiting sign-in to active SCIM directory members.

The list is the same for every organization under that parent, so any subsidiary's UUID works. It is returned only to API keys that are not restricted to a single organization.